# When the Message Batches API fits

The Message Batches API processes groups of Claude Messages requests asynchronously. It is a better fit than synchronous, one-at-a-time Messages requests when the volume is large, immediate responses are not required and cost efficiency matters. Typical workloads include large-scale evaluations with thousands of test cases, moderation of user-generated content, insights or summaries for large datasets, and bulk content generation such as product descriptions or article summaries.